**How the MCP tunnel proxy decides which upstream addresses to dial**

In the MCP tunnels feature of Claude Platform (research preview), the proxy is the component that forwards tunneled requests to your upstream MCP servers. Before it opens a connection, it validates the IP address that the upstream hostname resolves to. The purpose is protection against server-side request forgery (SSRF).

With default settings, only the RFC1918 private ranges pass this check: `10.0.0.0/8`, `172.16.0.0/12` and `192.168.0.0/16`. The proxy-to-upstream connection also works over IPv4 only. It should not be confused with the hop from cloudflared, the outbound connector, to the tunnel edge. The egress range listed in the tunnel network requirements describes that other hop.

When a hostname resolves to something outside the private ranges, the proxy logs `IP validation failed: <ip> is not a private address`. An operator who recognizes the address as legitimate can permit it by adding a CIDR to `upstream.allowed_ips`, choosing the narrowest block that covers it.

One property of this setting deserves attention. Once `allowed_ips` is set, it takes the place of the RFC1918 default and does not add to it. A list holding just one new CIDR therefore leaves out the private addresses that used to be allowed. Every private range that your other upstream MCP servers use has to be written into the list too.

At the opposite extreme, the entry `0.0.0.0/0` turns SSRF protection off completely. Avoid it anywhere other than local testing.